**Which endpoints cover projects, and do the newer-style ones show up too?**

Four Compliance API endpoints, available to Claude Enterprise organizations, cover them: List projects, Get project details, List project attachments, and Get project document content. A claude.ai project bundles related chats together with custom instructions, knowledge base content, and attached files or text documents. Through these endpoints you get project metadata, project details, and the attachments.

Projects in the new projects experience, where Claude runs the work in remote sessions, come back from these same endpoints. One difference to plan for is ordering: their attachments are sorted by file path instead of `created_at`. Call the endpoints with a Compliance Access Key that has the `read:compliance_user_data` scope.